Seeing `/compact` and other frequently used Claude Code commands near the top of a command list is the result of a change in the Claude Agent SDK for TypeScript. Release 0.3.346 placed the most used of Claude Code's own commands ahead of its other commands. The two places affected were the result of `supportedCommands()` and the `slash_commands` field of the init message.